**The `md5` field in file metadata**

`md5` is a field returned by the Claude Compliance API's Get file metadata endpoint, `GET /v1/compliance/apps/chats/files/{claude_file_id}`. It holds the lowercase hex MD5 of the file's preferred downloadable variant, as recorded at upload time, for example `5d41402abc4b2a76b9719d911017c592`. The value is null when no stored hash is available. If it disagrees with the `Content-MD5` header that the sibling `/content` endpoint sets, the header is authoritative.